**I changed my MCP App entry point, but Claude still shows the old state**

*Reloaded the Artifacts page five times. Nothing. How long does this take?*

A new or edited entry point, the mark that lists your MCP App on the Artifacts page, can take up to about two hours to appear in Claude, and reloading doesn't speed it up. To see it immediately:

1. Go to claude.ai/customize/connectors/yours and select your connector.
2. Open the three-dot menu and click **Refresh tools list**.

The refresh covers only your own account. Teammates and other users can still be waiting for the change after you see it.